**Q: Counting top-level review comments through GitHub's REST API gives the number of unresolved threads on a PR, so that's good enough for project-artifact, isn't it?**

Not according to the project-artifact skill. It says REST miscounts, because threads that have been resolved still carry their top-level comments. For that reason the skill restricts this count to GraphQL. Claude reads the review threads of the pull request at this path:

```
repository.pullRequest.reviewThreads(first:100){nodes{isResolved}}
```

It then counts the nodes with `isResolved: false`. That number is the unresolved review thread count for the PR.